**Q: The Brand Voice plugin has two agents with "analysis" in the name. What's the difference?**

They read different material and extract different things. In the Brand Voice plugin from the Claude marketplace, the conversation-analysis agent analyzes sales call transcripts to extract brand voice patterns, messaging effectiveness and tone variations. Its description suggests using it when processing multiple transcripts. The document-analysis agent analyzes brand documents to extract voice attributes, messaging, terminology and examples. It is meant for processing multiple brand documents or for cross-document pattern recognition.